A `.zip` downloaded from a Git host can carry a commit in its archive comment. When a Claude Enterprise organization uploads such a file to the Plugins API's Validate Plugin Marketplace Archive endpoint, the report passes along that commit's full SHA without verifying it; an archive with no recorded commit yields null instead. The field carrying this value is `commit_sha`. No branch name is reported for uploads, so the report's `ref` comes back null.